Counting tokens for Claude Fable 5.2 or Claude Mythos 5.2 involves the tokenizer that first arrived with Claude Opus 4.7. Controlling their reasoning is a matter of depth and not of on versus off, since both models keep adaptive thinking on at all times. A Claude API developer who wants either model to think more deeply or less deeply does it through the effort parameter.